**Splitting "field: value" lines from a cited Claude response**

A "field: value" line is the unit that application code turns into structured data after prompting the Claude API for one cited line per field. Lines with no colon are skipped. Each remaining line is split at its first colon into a name and a value, and spaces are trimmed from both. A line whose name is not an expected field, such as a closing note, is skipped too. In Python:

```python
def parse_line(line, fields):
    if ":" not in line:
        return None
    name, value = line.split(":", 1)
    name, value = name.strip(), value.strip()
    if name not in fields:
        return None
    return name, value
```